**Reply to a colleague: can two Anthropic organizations share one EFS bucket?**

Hi Dana,

You asked whether we can try customer-owned storage in our staging Anthropic organization and later move the same Amazon S3 bucket to the production organization. Please don't plan on that.

Customer-owned storage is the part of Enterprise Frontier Safeguards (EFS, currently in beta) that keeps a workspace's Sealed Safety Data in a bucket we own. The first time a bucket is used, it becomes tied to the Anthropic organization that used it, together with its name, its encryption key, and its roles. We should treat that tie as permanent. The bucket name you were saving for production would therefore be tied to staging, and so would the key and the roles.

Three actions count as first use. In the Claude Console, they are selecting the bucket for a workspace and saving, or creating a workspace with the bucket. In the API, it is the first attach request that succeeds.

That last one matters for your script. The Admin API can register, check, and attach a bucket, and it is a good fit for our many workspaces, though the setup file still has to come from the Claude Console. Before the script sends its first attach request, confirm that it is running against the organization that should keep the bucket.

For the cloud accounts, Anthropic recommends a dedicated one that holds only the bucket and that no other Anthropic organization has used for customer-owned storage. Following that advice gives staging and production one account each. An account that already holds other buckets is also an option.

Best,
Marek